**Q: Which Claude plans get RAG for projects? I'm picking a subscription and don't want to end up on the wrong one.**

Retrieval augmented generation (RAG) for projects is available on Claude's paid plans: Pro, Max, Ultra, Team, and Enterprise. A subscription to any of those five includes it.

RAG is the mode that lets a Claude project store more knowledge than fits in the context window, which is the amount of content Claude can work with at once. When the files in a project approach that limit, Claude turns RAG on automatically and searches the uploaded documents for relevant information instead of loading everything. That expands the project's capacity by up to 10x.